Audience segments, email templates, message copy and short links each have named tools that an AI assistant can use in an Attentive account. Segments have `create_segment` and `delete_segment`. Email has `create_email_template`, `get_email_template` and `get_email_branding_styles`, and `get_creative` is listed too. Copy and links have `generate_copy` and `create_short_link`. All eight belong to the Attentive MCP server, listed in the Claude marketplace as the Attentive plugin.